**Q:** I searched a Skill's Python files for `requests.get`, got zero hits, and marked it as having no external calls. Is that enough for an enterprise Agent Skill review?

**A:** That search is too narrow in two ways. The review checklist has you search the instructions as well as the scripts, and it names five network access patterns: `http`, `requests.get`, `urllib`, `curl`, and `fetch`. Run all of them across both kinds of content. A separate step covers redirect destinations: when the Skill references external URLs, verify that each one points to a domain you expect. Finish both checks before the Skill is deployed.